**`of(...)` factory methods in Claude Java SDK v3**

`of(...)` changes on beta Managed Agents classes in v3 of the Claude Java SDK (API version `2026-10-21`), where a required one-value `type` is filled in for you. A class left with one required field gains an `of` that takes that field. A class left with no required field loses `of(type)`, and its unions lose the overload that took the enum, such as `ofAlwaysAllow(type)`. Use the builder for it.

```java
BetaManagedAgentsTextBlock.of("Hello Claude!");
BetaManagedAgentsAlwaysAllowPolicy.builder().build();
```